**My app fetches, downloads and deletes individual Zoom Clips. What scopes apply, and what kind of delete is it?**

The delete is labeled a soft delete. The granular OAuth scopes reference in the Zoom plugin, which lives in Anthropic's knowledge-work-plugins repository, names that endpoint "Delete a clip(soft delete)" and maps it to `clips:delete:clip`. Getting a clip uses `clips:read:clip`, while downloading one is listed under a different read scope, `clips:read:download_clip`. All three come with an `:admin` variant: `clips:read:clip:admin`, `clips:delete:clip:admin` and `clips:read:download_clip:admin`.